**`skill_sharing_enabled` and `org_wide_skill_sharing_enabled`**

`skill_sharing_enabled` reports whether members can share skills and plugins with specific people. `org_wide_skill_sharing_enabled` reports whether members can share skills with the whole organization. Both are Boolean entries in the Claude Compliance API response of `GET /v1/compliance/organizations/{organization_id}/settings`. The second one has a caveat: when the response contains `claude_ai_skill_publish_policy`, use that setting in place of `org_wide_skill_sharing_enabled`.